**I'm not much of a scripter. Can I archive an old workspace on Claude Platform on AWS, or make a new one, by clicking through a UI?**

Yes. Creating, updating and archiving workspaces on Claude Platform on AWS can each be done in three places, and two of them are consoles. The AWS Console is one. The Claude Console is the other, with a condition: you need the Admin role there to perform these workspace operations. The third route is the Admin API, which is the programmatic option for when you later want a pipeline to handle it. If you don't hold the Admin role in the Claude Console, look to the AWS Console or the Admin API instead.